Priya, a backend developer, checks her documentation bot by typing a few questions into it after each change and eyeballing the replies. She wants a repeatable test file but is unsure what it should contain.

The Claude Cookbook's retrieval augmented generation (RAG) guide, published July 2, 2024, offers a pattern. Its synthetically generated evaluation dataset lives at `evaluation/docs_evaluation_dataset.json` and holds 100 items. Every item has four fields: `id`; `question`; `correct_chunks`, a list of documentation URLs with section anchors that retrieval should return; and `correct_answer`, the ground truth. With both chunks and answers recorded, Priya can score retrieval and final answers separately.

```json
{
  "id": "efc09699",
  "question": "How can you create multiple test cases for an evaluation in the Anthropic Evaluation tool?",
  "correct_chunks": [
    "https://docs.claude.com/en/docs/test-and-evaluate/eval-tool#creating-test-cases",
    "https://docs.claude.com/en/docs/build-with-claude/develop-tests#building-evals-and-test-cases"
  ],
  "correct_answer": "To create multiple test cases in the Anthropic Evaluation tool, click the 'Add Test Case' button, fill in values for each variable in your prompt, and repeat the process to create additional test case scenarios."
}
```